**`--exclude-dynamic-system-prompt-sections`**

`--exclude-dynamic-system-prompt-sections` is a Claude Code CLI flag for non-interactive mode. It is the equivalent of the Claude Agent SDK's `excludeDynamicSections` option (`exclude_dynamic_sections` in Python). In the SDK, that option moves per-user context from the `claude_code` preset's system prompt into the first user message, so identical configurations can share a prompt cache entry across users and machines.